**How a tenant administrator clears blocked steps in Claude for Government**

An organization owner in Claude for Government may find a readiness step marked **Waiting on your tenant admin**, meaning the tenant administrator is the one who has to act before it clears. The tenant administrator has a single view that gathers the checklists of all organizations and lets them resolve the steps that are waiting on them. This combined view is the tenant Readiness page.